A release manager at a travel agency is due to sign off on a new support chat for the booking site on Friday. The method names in the code were copied months ago from internal notes, and she wonders whether they can still be trusted.

The Contact Center Web preflight runbook in the partner-built Zoom plugin, from Anthropic's knowledge-work-plugins repository, warns against assuming so. It says "SDK/API names can drift by version" and asks that current names be validated against the docs or raw docs before release.

It lists where to check. The official Zoom pages are https://developers.zoom.us/docs/contact-center/web/ and https://developers.zoom.us/docs/contact-center/web/sdk-reference/, and the raw docs in the repository are under `raw-docs/developers.zoom.us/docs/contact-center/web/`. She has an engineer compare each Zoom SDK and API name in the code with those pages before she approves the release.